**Q: I assumed any job with multiple LLM calls has to be a chain, with each call feeding the next. I need the same analysis for four separate audiences. Do I chain them?**

No, a chain is the wrong fit here. The Claude Cookbook notebook "Basic workflows" (December 19, 2024, Python) separates the two patterns. Prompt chaining breaks a task into sequential subtasks where each step builds on previous results. Parallelization distributes independent subtasks across multiple LLM calls that are processed concurrently. Your case is the second: one prompt applies to several inputs, and no analysis needs the result of another. The notebook's own example is a stakeholder analysis, where the investor write-up never depends on the employee write-up. These workflows trade cost or latency for potentially improved task performance, and the code is sample code, not production code.